A journal referee knows that a proof restated in someone else's words can lose the very error that needed finding. Looking at a colleague's run of `/math-proof:siege`, from the math-proof plugin, she asks what text the checkers saw. A verify query carries the complete argument verbatim. The judge sub-agent assembles the query file from the answer file with the shell (`cat`, `sed`) and does not retype or paraphrase it. The query asks for a step-by-step check of every inference, ending in an explicit verdict on whether the chain proves the claim exactly as stated. Verify queries count as attempt queries, so their first line is `kind: attempt` and they name the [GOAL] entry they audit. A positive certification is recorded in the ledger as a PROVED [AUDIT] line naming the query's locator, such as `round3_q2`, and citing by number the [GOAL] entry it certifies.